An engineer at a university system is retiring one integration and launching another, and both span every campus organization. The parent organization is enrolled in Centralized Management and includes a Claude Enterprise organization, so its Admin API keys can work across all organizations under it. She needs to know where those keys are handled and whom to ask.

Keys under Centralized Management are created and deleted on the API keys page of admin.claude.com, at https://admin.claude.com/api-keys, under **Identity and access**. The required role follows from the key's scopes, meaning the permissions it carries:

* A key with Compliance API scopes needs the parent organization owner.
* A key with group scopes only can be handled by a parent organization owner or admin.

As a parent organization admin, she can create the new groups-only key herself. Deleting the old key, which has Compliance API scopes, is a job for the parent organization owner.